**Q: Our policies and backend systems change constantly. If we build an agent with Cresta Conductor, how would we know it still behaves properly?**

A: Conductor has an evaluation module for this. It takes the requirements and edge cases captured during the build phases and turns them into tests, which let users check whether their agents are performing as intended. Teams can then monitor the workflows that need to work every time as policies, connected systems, and conversation patterns change. In practice, this gives a team a way to update an agent as the business changes without losing the reliability of the workflows it has already hardened.